**A 12-month target with catalysts and risks**

Twelve months is the horizon for the price target in an initiation report drafted with Anthropic's initiating-coverage skill, and the target is shown with its percentage upside from the current price. Between three and five key catalysts, each with a specific timeframe, and between three and five key risks to the target, each with quantified impact, must accompany it. The rating is one of five: BUY, OUTPERFORM, HOLD, UNDERPERFORM or SELL. These draft contents, meant for review by a qualified professional, appear under Price Target & Recommendation in the skill's Task 5 reference in anthropics/financial-services.